**Q: Zapier itself is linked. Where do I log in to my actual app? Do I give Claude my password?**

You sign in on Zapier's page, never in chat. In Anthropic's small-business plugin, the build-connector skill checks the app's connection by calling `manage_zapier_connections` with `selected_api`, the app identifier returned earlier by `discover_zapier_actions`. If no connection exists yet, the call returns an auth URL, which Zapier's own error text calls `connectAuthUrl`. Claude shares that link and asks you to confirm once you've connected. Since nothing can run until you sign in, the skill treats that click as the natural consent moment.